Renewal deadlines keep approaching whether or not anyone is working a matter, so Anthropic's claude-for-legal IP Counsel Plugin watches for them on a schedule rather than only when a command is invoked. An agent follows the portfolio register of registrations and brings upcoming renewal deadlines to the user's attention as often as the user has set, with weekly as the default. That agent is named `ip-renewal-watcher`.